**Error text in `drop_block_probe.py --json` output**

`drop_block_probe.py` replays captures against the first-party Claude API to test preserved thinking, which binds `thinking` blocks to their conversation on models such as Claude Mythos 5.2. Its `--json` output treats errors in two ways. The conversation check's own 400s are stored as a reconstruction of their fixed form: block path, fixed clause and first-changed-message diagnostic, never the server line itself. Every other error is reduced to its type and field path, because API validation messages can echo request values. The full text still prints on the terminal.